A backend that starts Claude Managed Agents sessions on Claude Platform on AWS and later reads them by ID calls `POST /v1/sessions` and `GET /v1/sessions/{id}`, so its IAM policy needs `CreateSession` and `GetSession`. Further operations each add an `aws-external-anthropic` action. Enumerating with `GET /v1/sessions` requires `ListSessions`, modifying with `POST /v1/sessions/{id}` requires `UpdateSession`, `POST /v1/sessions/{id}/archive` requires `ArchiveSession`, and `DELETE /v1/sessions/{id}` requires `DeleteSession`. Session activity on these routes is logged in CloudTrail as Data events.